**I'm a solo bug bounty hunter, so the systems I test belong to other companies. I assume that's "external use" under Claude's Cyber Verification Program and I need extra approval?**

That assumption is wrong as long as you work independently. In the Cyber Verification Program (CVP), internal use covers two things. The first is security work on your own organization's code, products, and infrastructure. The second is bug bounty research and coordinated disclosure that you do independently, within the program's rules, rather than for a client.

Every approved CVP tier covers internal use, including Defense Access, the tier open to individuals. The line shifts when you do the work for a client: security work for customers is external use and requires a separate approval.